**Troubleshooting files on self-hosted Claude Managed Agents (Kubernetes)**

These entries apply to the Files API preview on a self-hosted Claude Managed Agents server with sandboxes on Kubernetes. Copying refers to the feature that moves files into and out of those sandboxes.

**Copying is on, but a session shows no sign of it.**
Check when the session got its sandbox. Copying doesn't reach sessions whose sandbox already existed when you turned it on. Start a new session.

**Sandbox pods won't start after an upgrade.**
Confirm that you rebuilt the `cma-filesync` image, which the copying container uses. The pods depend on it, and every upgrade calls for a fresh build from the new archive. In the archive's top directory, set `$REGISTRY`, `$TAG`, and `$PLATFORM` as for the other images, then run:

```bash
docker buildx build --platform "$PLATFORM" -f kubernetes/filesync/Dockerfile -t "$REGISTRY/cma-filesync:$TAG" --push .
```

**A file request returns `400`.**
Look for the `self-hosted-files-2026-12-09` beta on the request. The server answers `400` when it is missing from any request that uploads, lists, reads, downloads, or uses a file. Apart from this beta, uploading works as it does on the hosted service.

**The agent wrote an output that you can't find.**
The server may have failed to store it. Such failures are reported in `session.error` events, which you list with both betas. In the Python SDK, with `client` pointed at your server:

```python
betas = ["managed-agents-2026-04-01", "self-hosted-files-2026-12-09"]
errors = client.beta.sessions.events.list(
    session_id, types=["session.error"], betas=betas
)
```